**I'm on Max, so I assumed all of Claude Code's code reviews come out of my plan's usage. Is that true for the ultra one too?**

Only the local `/code-review` counts toward normal usage. `/code-review ultra` starts ultrareview, a premium cloud review that costs roughly $5 to $25 per review after any free runs, depending on the size of the change.

Pro, Max, and Ultra accounts get three free runs, a one-time allotment that doesn't refresh. After those, reviews bill as usage credits, which are separate from your plan's included usage and must be turned on before a paid review can launch. Team and Enterprise plans have no free runs and are billed to the organization. Ultrareview is a research preview, so pricing may change.